# Taking inventory of keys that touch Safety Cases on Claude Platform

An admin who wants to know which existing keys can see Safety Cases data has three kinds of key to look for. The data comes through the Safety Cases API, a beta part of the Compliance API, and it has two layers. Safety Cases and Safety Notices form the first layer, and they never contain a message's prompt or response. The flagged messages form the second.

**Pass 1: Console Admin API keys.** Creating one involves no scope selection, and every key made while the API is available to the organization gets access. Such a key automatically holds `read:compliance_review_cases`, for listing and reading Safety Cases and Safety Notices, and `write:compliance_review_cases`, for responding to a Safety Case. Reading a flagged message takes an access token. Record who holds each key, delete the unneeded ones, and limit who can create more.

**Pass 2: keys with `read:org_audit`.** First establish whether the organization has a parent organization. If it does, and the API is available, these keys can read Safety Cases and Safety Notices, for their own organization only. Without a parent, they can't. In some organizations they can read flagged messages too.

**Pass 3: keys with `read:compliance_user_data`.** These can also read flagged messages in some organizations.

**Note the wider reach.** Among the keys from passes 2 and 3 that read flagged messages, some reach the flagged messages of every organization under their parent organization. Mark that possibility in the inventory, since it goes beyond the own-organization limit that `read:org_audit` keys have for cases and notices.